**Nothing opens after installing the SDK**

The manager of a farm cooperative asks a part-time developer for an agent that checks grain prices on buyers' websites. He installs Anthropic's Python SDK and looks for the call that launches a browser. There is none.

The browser and computer toolsets, in beta in the Python and TypeScript SDKs, connect Claude to a browser or desktop. They run the configured checks, send each call that passes to a driver, and build the `tool_result`. The SDK includes no browser, desktop, ready-made driver or URL policy, so the developer supplies these.

A driver is the code that operates the browser or desktop. The place to start is a provider's driver, such as a partner integration, which gets an agent running in a few lines. If none fits, he can write one with a library such as Playwright. The example browser driver in the claude-quickstarts repository is not production code.